Ending a turn does not end a slow job. On the Claude Messages API, an application might mark a test run as still running and then get back only text for the user, with no `wait` call and no other tool call. Nothing has gone wrong. The application lets the tests finish and then delivers the outcome in a new `user` message. The async tools feature treats this as one of the regular ways for Claude to respond.